A migration plan for a chart-reading service might have two tasks and one non-task. Task one: replace hosted-image links and Files API `file_id` references with base64-encoded images. Task two: confirm that the largest Messages API requests fit a smaller size limit than the Claude API allowed. The non-task is switching models for the sake of image support, as every Claude model keeps vision at the destination. That plan describes a move from the Claude API to Claude Models on Google Cloud (Google managed).